`script_failed` is the failure kind Claude Desktop reports when the install script for an EDR (endpoint detection and response) sensor ran and failed, or when Claude's virtual machine couldn't start the script or lost track of it. Common reasons are `script_exit_nonzero`, `script_timeout`, `script_signaled`, `script_not_started` and `script_outcome_unknown`. For `script_exit_nonzero` and `script_not_started`, the failed event's `exit_code` attribute gives the script's exit code.